A sales manager wants one Notion query for deals that are open and are either large or closing this week, with the most recently edited shown first.

The notion-api skill in Anthropic's claude-tag-plugins repository describes compound filters, which combine conditions as `{"and": [c1, c2, ...]}` or `{"or": [c1, c2, ...]}`. They can be nested to two levels. Her request fits within that limit as an `or` inside an `and`, where `c1`, `c2` and `c3` stand for individual conditions:

```
{"and": [c1, {"or": [c2, c3]}]}
```

Ordering goes in `sorts`, either by a property or by a timestamp:

```json
[{"property": "Name", "direction": "ascending"}]
```

```json
[{"timestamp": "last_edited_time", "direction": "descending"}]
```

She uses the second form. Both `filter` and `sorts` belong in the body of `POST /data_sources/{id}/query`.